`npm install @anthropic-ai/sdk` adds the TypeScript client used for Claude Managed Agents. Its default export, `Anthropic`, is constructed without arguments in the usual case and resolves credentials from `ANTHROPIC_API_KEY`, `ANTHROPIC_AUTH_TOKEN` or an `ant auth login` profile. This form is preferred for local development, and keys should not be hardcoded.

```typescript
import Anthropic from "@anthropic-ai/sdk";

const client = new Anthropic();
```

The variant `new Anthropic({ apiKey: "your-api-key" })` is reserved for programs that must inject a specific key.